**Effective-settings response: scope and identifier**

The effective-settings endpoint in the Claude Compliance API covers one organization per call and reports the data-privacy, security, and capability settings actually in force for it. Its response names the organization in `organization_id`, given as a bare UUID identical to the `uuid` from List organizations. The same field name on Activity Feed, chat, and project records uses an `org_` prefix, and the settings response does not follow that form.